A team making a mobile app build assistant wants Claude to answer questions while a ten-minute build runs, and it needs to pick a model. The fitting feature is async tools on the Messages API: the application answers the build call right away with a `tool_result` whose `status` is `"running"`, then sends the real result later. It needs no beta header of its own, but the model must support it.

Claude Opus 4.8 and newer models do:

- Fable: `claude-fable-5-2`, `claude-fable-5-1`, `claude-fable-5`
- Mythos: `claude-mythos-5-2`, `claude-mythos-5-1`, `claude-mythos-5`
- Opus: `claude-opus-5-6`, `claude-opus-5-5`, `claude-opus-5`, `claude-opus-4-8`
- Sonnet: `claude-sonnet-5-6`, `claude-sonnet-5-5`, `claude-sonnet-5`
- Haiku: `claude-haiku-5-5`

Any of these IDs can go in the build assistant's `model` field. An older model rejects a request that uses the feature with a 400 error.